Three developers at a bicycle courier company gave three answers when asked how much certificate handling to automate. Their job was to connect Claude to an in-house route planner.

An MCP tunnel in Claude Enterprise has an arrangement for each answer. The arrangements differ in how much work goes to the setup component of the tunnel stack, the software you deploy for the tunnel.

- **Setup token:** the setup component creates and adds the certificate authority (CA), and it issues and renews the server certificate.
- **Your own CA:** you create the CA and an Owner adds it in claude.ai. The setup component still issues and renews the server certificate.
- **Your own server certificate:** you create the CA, an Owner adds it, and you also issue and renew the server certificate.

Whichever one the couriers pick, replacing the CA in time for its expiry stays with them.